**Q: Just confirming: the contracts have to sit on the same machine as the Contract Reasoning server, and I can't pull them in through a connector yet?**

Right on both counts. The Contract Reasoning skill in Anthropic's experimental Claude for Healthcare plugin is single-user and local-only. Contracts must be on the local filesystem, on the same machine as the local MCP server that ships with the plugin and acts as the skill's engine. The skill's README describes MCP connectors and other data-access patterns as planned, so for now the files need to be on that machine before the skill can read them.